**Q: I'm a lawyer with zero technical background. Am I right that I can just describe what I want to Claude Code in ordinary sentences?**

That was Mark Pike's experience, and Anthropic's December 2025 guidance for lawyers adopting AI, drawn from it, includes using natural language to describe what you need. Pike, a product lawyer at Anthropic who doesn't know how to code, was put off at first. "The first time I saw Claude Code, it looked like something from the Matrix," he recalled. "Lines of code scrolling by, intimidating at first glance. But then I just typed a normal sentence, describing what I wanted. And it worked."